Pages, prompts and analytics account for six tool names on one Claude marketplace listing. For pages there are `list_pages`, `get_page_details` and `get_page_prompts`. Prompts and analytics are covered by `list_aeo_prompts`, `get_prompt_answers` and `query_analytics`. All six belong to the AirOps plugin for Claude, whose listing on claude.com names AEO analytics among the things that it gives a user access to.